Keywords that aren't part of JSON Schema should be deleted from any schema sent to Claude Opus 5.6 with structured outputs or strict tool use, since most of them return a 400 error. `nullable` gets a replacement: an `anyOf` listing the original schema and `{"type": "null"}`. Changing a tool's schema counts as an edit to earlier turns, and Claude Opus 5.6 conversations need to be append-only, so the cleanup is best made in new conversations where possible.